**Restricting Claude access by AWS organization or request tag**

*Hey all, we've got lots of AWS accounts, and I'd love our Claude Workload Identity Federation rule to look at the AWS org or some tag we attach to the request. Does the token even include that?*

It does. Besides the role ARN in `sub`, a token from AWS STS `GetWebIdentityToken` carries a claim named `https://sts.amazonaws.com/`. Inside it are `aws_account`, `org_id`, `principal_id`, and any `request_tags` that the caller passed. When matching on the audience and role ARN isn't fine-grained enough, add a `condition` to the federation rule, written in Common Expression Language (CEL), that matches on those values. For your case, the relevant ones are `org_id` and `request_tags`.